Copying a working file seemed the fastest route. Ben, who does QA for a mobile app, duplicated his team's test-review agent in `.claude/agents/`, renamed the file and rewrote the instructions. Claude Code never lists the new agent.

Two causes are worth checking inside the file. A filesystem-based subagent, meaning an agent defined as a markdown file, may never appear in Claude Code because its frontmatter (the YAML portion of the file) is invalid, or because its `name` duplicates another agent's.

Ben opens the copy and reviews the YAML for errors, then checks whether an existing agent already uses the same `name`. His copy still carries the original's `name`, so he changes it to an unused one. Claude Code watches `.claude/agents/` and `~/.claude/agents/`, so it normally picks up the edited file within a few seconds, without a restart.